Two requests land on the developer of a podcast ad-copy tool. A teammate wants the HTTP headers from one particular Claude call, and the ops lead wants the status code of all calls printed.

Each has its own answer in the Anthropic Rust SDK (beta). For the single call, add `with_response()`, which returns the status, headers and body:

```rust
let response = client.messages().create(params).with_response().await?;
println!("{} {:?}", response.status(), response.headers());
println!("{}", response.into_body().text());
```

For all calls, use middleware, meaning code that runs around each request. Build it with `middleware::from_fn()` and set it on the client builder:

```rust
let log = middleware::from_fn(async |request, next| {
    let response = next.run(request).await?;
    println!("{}", response.status());
    Ok(response)
});
let client = ClientBuilder::from_env().middleware(log).build()?;
```

Both can read `response.status()`. The difference is scope: `with_response()` affects the call it is attached to, while middleware covers every request from that client.